**Why a refused upload can look successful in Python**

A Claude connector's tool refuses a file, yet the result arrives without its error flag and reads as a success. With the Python SDK `mcp` 2.3.0, this can happen to a low-level `Server` that receives uploads through the experimental `io.modelcontextprotocol/files` extension. Setting `"isError": True` is not enough, because the SDK can drop that key from a `complete` result that lacks a valid `content` list. To prevent it, give every `complete` dictionary a `content` list, for example:

```python
"content": [{"type": "text", "text": "This tool doesn't take a file's data in the call."}],
```